**We changed the default in Organization settings > Models on our Enterprise plan, but Claude Code in my terminal still starts on a different model. What's overriding it?**

Check whether your organization also configures Claude Code through `managed-settings.json`. When `model` is set in managed settings, it takes precedence: the Claude Code CLI and IDE start on that model and ignore the default chosen in Organization settings > Models. The file applies only to sessions that run on the device that has it.

If `model` isn't set there, check your version. Members on Claude Code CLI versions earlier than 2.1.199 won't pick up the organization default. For consistent behavior across all Claude Code surfaces, Anthropic recommends setting the default only in Organization settings > Models.